`bundle_id` and `domain_id` are the two path parameters of Get Bundle Domain, a beta Claude Tag endpoint in the Claude API that retrieves one network rule of a Bundle. Both are strings. `bundle_id` identifies the Bundle and starts with `capp_`. `domain_id` identifies the Bundle Domain, meaning the rule itself, and starts with `apr_`. They fill these positions in the path:

```
GET /v1/organizations/claude_tag/bundles/{bundle_id}/domains/{domain_id}
```